**403 vs. 409 vs. 503 from Delete project**

*My Compliance API script treats every failed Delete project call as "retry later." It targets Claude Enterprise projects in the new projects experience. Is that too blunt?*

Yes, because the failures fall into three groups with different causes:

- **403** points to a delete refused by organization settings.
- **409** points to sessions that block the delete, and nothing is deleted in that case.
- **A timeout, 429, or 5xx** is the partial-delete-and-retry case, where some sessions may already be deleted and stay deleted.

For the last group, don't repeat the call if the response carries `x-should-retry: false`. Otherwise repeat with backoff after a timeout or 5xx, and wait at least `retry-after` seconds after a 429.